**What are the possible answers from the readiness check on self-hosted Claude Managed Agents, and which ones should worry me?**

The endpoint is `/cma-server/readyz`. On the Docker Compose stack, query it from the host:

```bash
curl -s http://127.0.0.1:8400/cma-server/readyz
```

`"status":"ready"` is the answer you want, and it means that the server is ready. `"status":"degraded"` depends on timing: for a few seconds right after start it's normal, because the server's first checks are still running, so ask again shortly. If the status stays `degraded` beyond that, it's time to troubleshoot. An answer of `"status":"not_ready"` calls for troubleshooting too.